A tool with side effects shouldn't execute before you know how Claude's turn ends, because the turn may go on to fail its schema (stop reason `schema_enforcement_failed` on models later than Claude 5.5). The beta tool runner in the Python and TypeScript Claude SDKs has a setting under which a finished call can execute ahead of the stop. Keep it disabled for such tools. It is called `run_tools_eagerly` in Python and `runToolsEagerly` in TypeScript.